Task budgets are a beta feature of Claude Platform that hand Claude an advisory number of tokens for a whole agentic loop, meaning all the work the model does in response to one user message. Thinking, tool calls, tool results and output all draw on the allowance. On supported models such as claude-opus-5-6, Claude receives a running countdown of what is left, uses it to prioritize its work, and finishes gracefully as the tokens are consumed.